# Making a "never touch these files" rule stick

Omar administers a shared repository with several files that must never be edited. He wrote "do not change these files" into an instruction file in the team's Claude Code plugin, and he wonders whether that is the right place for a rule with no exceptions.

His instruction file is a skill, a `SKILL.md` that Claude can load when its description matches the task. A rule that must hold every time, such as blocking edits to protected files, belongs in the plugin as a hook instead.

A hook runs something automatically at a point in Claude Code's lifecycle. It can be a shell command, an HTTP request, an MCP tool call, a prompt to a model, or a subagent. Omar saves the plugin's hooks in `hooks/hooks.json` at the plugin root, then runs `/reload-plugins` or starts a new session to load them.